**Design note: a permission gate in front of custom tools (Managed Agents, Java SDK)**

*Context.* Our Java service drives Managed Agents sessions through `client.beta().sessions()` and runs a custom tool that restarts a staging server. A custom tool is one that our client runs: the session emits an `agent.custom_tool_use` event, and we send back the result.

*Decision.* Every such event passes through a gate that reads `evaluated_permission` before any tool code executes.

| `evaluated_permission` | What the gate does |
|---|---|
| `ask` | Confirms the call first, and only then runs the tool |
| `deny` | Does not run the tool and sends no answer for the call |

The `deny` row covers the reply as well as the execution. The service must not post even a short result such as "skipped" for a denied call.

*Reply path.* After a permitted run, the result goes back as a user event. Both classes live in `com.anthropic.models.beta.sessions.events`.

```java
client.beta().sessions().events().send(session.id(), EventSendParams.builder()
    .addEvent(BetaManagedAgentsUserCustomToolResultEventParams.builder()
        .customToolUseId("sevt_abc123")
        .addTextContent("Staging server restarted.")
        .build())
    .build());
```

The gate hands the event's id along with the call, because `customToolUseId` has to carry the id of the `agent.custom_tool_use` event that the result answers. The value `sevt_abc123` stands in for that id.

*Restarts.* Losing the connection does not release the service from answering paused tool calls. After reconnecting, it answers them as the normal streaming loop does, and it also checks the session's event history for any `ask` that has neither a confirmation nor a result. Each of those calls is answered too.